The frontmatter of `/ralph-loop`, the Ralph Loop plugin's command for Claude Code, has an `allowed-tools` list with a single entry and a `hide-from-slash-command-tool` setting. Frontmatter is the block of settings between `---` lines at the top of the command file, and these two lines read:

```yaml
allowed-tools: ["Bash(${CLAUDE_PLUGIN_ROOT}/scripts/setup-ralph-loop.sh:*)"]
hide-from-slash-command-tool: "true"
```

The one listed tool is Bash running the plugin's setup script, `scripts/setup-ralph-loop.sh`. The value `"true"` is written as a quoted string.